**Ask where prompts get read today**

Getting an app's owner to really read proposed test cases is the aim of an eval input review for a Claude application. If the team keeps prompts in markdown files with a house style, the cases go there in that style. If it has a transcript viewer or a favorite notebook, the cases go there. A fresh format is the fallback for owners with no such tool. The principle is to match the existing workflow.